**Q: The reference database for the anthropics/healthcare fraud-detection skill is checked into the repo and lives in the plugin's install folder, correct?**

A: No on both counts. The data is populated at runtime and never committed. It lands under `~/.claude/data/healthcare/fraud-detection/`, and setting `$CLAUDE_HEALTHCARE_DATA` overrides the parent directory. There you will find `data-cache/reference/<quarter>/reference.duckdb`, which holds about 37M rows in about 2GB, along with the policy text files `policy/*.txt`. The same tree holds `data-cache/corpus.duckdb`, loaded by following `LOAD-CLAIMS.md`. Never write to the plugin install path: it is a versioned cache that gets wiped on upgrade.